**`found` with no labels versus `not_applicable` (Inference hooks)**

`found` and `not_applicable` are values of `sensitivity_labels.type` in a file frame, the upload request that Inference hooks sends to a Claude Enterprise organization's AI security server (file checks are in beta). `found` brings a `labels` list of at most 16 entries in no set order, and an empty list says that Anthropic found no Microsoft Purview label:

```json
{"type": "found", "labels": []}
```

`not_applicable` says something different: Anthropic doesn't read labels from this kind of file, images and text files being examples.